**Q: An older service of ours has `claude-opus-4-1-20250805` hardcoded. I always thought a dated model ID stays callable indefinitely. Can I leave it?**

No, dated IDs get retired too. That ID is Claude Opus 4.1, whose deprecation was announced on June 5, 2026. Its retirement on the Claude API was scheduled for August 5, 2026, two months after the announcement.

The deprecation notice recommended migrating to Claude Opus 4.8, whose model ID is `claude-opus-4-8`. Replace the hardcoded `claude-opus-4-1-20250805` in your service and test your prompts on the new model. Claude Opus 4.8 supports a 1M token context window by default on the Claude API and 128k max output tokens.